**My billing script reads `output_tokens` from the streamed AssistantMessage of my hosted agent, and it says 0 even though there's clearly a long reply. Is something broken?**

The Claude Cookbook "Hosting your agent" notebook (May 22, 2026) shows the same thing. In its post-restart run, a Claude Agent SDK research agent on `claude-sonnet-4-6` streamed an `AssistantMessage` with a full written summary, yet that message's `usage` listed `"output_tokens": 0`.

The final `ResultMessage`, sent just before `event: done`, reported `"output_tokens": 447` in its `usage` and gave the run's cost as `"total_cost_usd": 0.028029`. Point your script at the message whose `type` is `ResultMessage` to get the output token count and the cost of the run.